The **Claude's connectors** tab, under **Claude's access** in **Organization settings > Claude Tag**, is where a tool's key is given to Claude Tag, Claude working in Slack channels. Click **Add**, add a connector for the tool, and paste the key created in Claude's account. The first credential added for a service from this tab is on in every workspace and channel as soon as it is saved. For narrower reach, check where the new connector applies before saving.